**Q: What's in Claude for Financial Services? Short version, please.**

Three things:

1. **Financial data connections**, so that Claude can work with financial data tools.
2. **Specialized Skills** for institutional-grade analysis and frameworks, for example Skills for financial analysis or valuation.
3. **Expert implementation support**, which takes the form of tailored onboarding, training, and best practices.

The first item is the ability to connect Claude to financial data. The second and third are the expanded services that Claude for Financial Services adds on top of that ability: the Skills address the analytical work itself, and the support helps a team put Claude into use.